A startup founder coding against a deadline keeps losing time when his usual model is overloaded. He wants Claude Code, Anthropic's agentic coding tool, to move to another model without his help.

Claude Code 2.1.166 added the `fallbackModel` setting. It configures up to three fallback models, which are tried in order when the primary model is overloaded or unavailable, so he lists his preferred substitute first. The release also made the `--fallback-model` flag apply to interactive sessions.

A related change covers errors. When the API rejects a turn with an unexpected non-retryable error, Claude Code retries that turn once on the fallback model. Four kinds of error are excluded and still surface immediately: auth, rate-limit, request-size and transport errors. If he hits a rate limit, he sees the error right away.